**Where a deployment keeps its user message**

The instruction "Compile yesterday's orders into report.md." appears in Anthropic's sample deployment for the Claude Managed Agents beta as a user message event. A deployment is an agent configured to run autonomously, and `GET /v1/deployments/{deployment_id}` retrieves it. The event has this form:

```json
{"type": "user.message", "content": [{"type": "text", "text": "Compile yesterday's orders into report.md."}]}
```

In the Get Deployment example response, the array that contains this event is named `initial_events`.